**When I list memories with `depth` set to `1`, some items in the response aren't actual memories. That's expected, isn't it?**

It is. In the beta Memories API for Claude Managed Agents memory stores, each item in a List Memories response is a `BetaManagedAgentsMemoryListItem`, which is a union of two types:

- a `memory` (`BetaManagedAgentsMemory`)
- a `memory_prefix` marker (`BetaManagedAgentsMemoryPrefix`), which appears when `depth` is `1`

The list call is `GET /v1/memory_stores/{memory_store_id}/memories`. Code that reads its results with `depth` at `1` has to handle both kinds of item, since an entry may be a `memory_prefix` marker and not a `memory`.